Daniel, who leads a small game studio's tooling, added `mcp__docs` to his Claude Code `deny` rules and assumed the server was fully shut out. Later he saw that Claude could still read content from it, and he suspected a typo in his rule.

The rule was fine. In Claude Code, `deny` rules aimed at an MCP (Model Context Protocol) server's skills or tools leave normal resource reads allowed. Resources are pieces of content that a server exposes for reading. To block those reads, Daniel runs `/permissions` in the terminal and adds this to `deny`:

```text
ReadMcpResourceTool
```

The effect reaches further than `docs`. Denying this tool blocks resource reads on every server. It also blocks the supporting files of MCP skills that he allows, so Daniel weighs that cost for his other servers before adding it.